**Review Checklist for a Draft Nonconformance Report under `ncr-writeup` Rules**

Anthropic's Claude for Manufacturing plugin has a skill, `ncr-writeup`, that scopes a nonconformance (decides how many parts are suspect) and then plans containment. A reviewer can test a draft against these rules from the skill.

**Has the scope been trimmed for appearance?**
The skill's instruction to Claude is direct: "Never narrow the scope to make the number look better." Its reference identifies this as the failure that turns a contained problem into a recall. A wider scope with an honest explanation can be defended, while a narrow scope resting on traceability nobody has cannot.

**If a process drifted, what fixes the ends of the time window?**
The suspect scope for a drifting process is a span of time, and both its start and its end must come from the evidence actually in hand. Convenience is not a valid boundary.

**If a gage's calibration lapsed, is every inspection since the lapse included?**
The scope covers all inspections that gage performed after the lapse. According to the reference, this ranks among the most common audit findings, and the true scope usually turns out much larger than first assumed.

**Was the `inventory` tab read before the ERP?**
The tab lists on-hand quantity by part and location, and the skill consults it ahead of the enterprise resource planning system. A draft that reports zero on hand because the tab is missing has broken the rule.

**Are customers kept apart?**
Where several customers are affected, the draft needs separate containment entries and a separate notification for each. Merging is never allowed, because contractual clocks and contacts differ by customer and no customer may appear in another's notification.